`json.RawMessage` and `[]byte` are accepted as the input type of a tool handler in the Anthropic Go SDK's `toolrunner` package. A handler is the function that executes a tool for Claude, and choosing either type lets it parse the tool's JSON input itself. In the example, `schemaBytes` holds the tool's JSON schema.

```go
rawTool, err := toolrunner.NewBetaToolFromBytes(
	"process_data",
	"Process raw JSON data",
	schemaBytes,
	func(ctx context.Context, input json.RawMessage) (anthropic.BetaToolResultBlockParamContentUnion, error) {
		// Parse the JSON yourself
		var data map[string]any
		json.Unmarshal(input, &data)
		// ...
	},
)
```